**Q: Claude Desktop won't start my SSH session in the directory I picked. Our allowed folder list has a `%VAR%`-style path. Related?**

Probably. For SSH remote sessions, administrators list the folders that users work in on the host in the `allowedWorkspaceFolders` setting, and Claude Desktop refuses to start a session in a directory outside every entry. The list is evaluated on the host, where `%VAR%` entries are ignored, so such an entry allows nothing there. On the host, `~` stands for the SSH user's home, not the home folder on your device. Ask your administrator to add an entry that covers your working directory on the host, such as `~/projects` if you work there.